Anthropic's guide "The AI investment firm" says that deal teams can ask Claude for three kinds of Excel modeling output: leveraged-buyout models, credit models or cap tables (capitalization tables). The inputs it names are confidential information memorandums, abbreviated CIMs, and data rooms. The guide places these requests under its use case of updating and building models in Excel.